**Checking signatures in Python without extra packages**

No third-party package is needed to authenticate the Inference hooks requests that Anthropic sends to a Claude Enterprise organization's AI security server, its HTTPS verdict service. First reject requests lacking the `webhook-id`, `webhook-timestamp` or `webhook-signature` header, or with an unparseable timestamp or one over 300 seconds off. Those headers supply `message_id`, `timestamp` and `signatures` in this function fragment, and `body` is the raw bytes:

```python
try:
    key = base64.b64decode(secret.removeprefix("whsec_"), validate=True)
except ValueError:
    return False
if not key:
    return False

payload = f"{message_id}.{timestamp}.".encode() + body
expected = b"v1," + base64.b64encode(
    hmac.new(key, payload, hashlib.sha256).digest()
)
return any(
    hmac.compare_digest(expected, candidate.encode())
    for candidate in signatures.split()
)
```

Candidates are encoded since non-ASCII `str` input makes `hmac.compare_digest` raise. Ready-made libraries for most languages come from the Standard Webhooks project.